# How vault credentials work in Claude Managed Agents

Claude Managed Agents (beta, header `managed-agents-2026-04-01`) provides vaults as the place to store every secret an agent's work depends on. Keys do not belong in system prompts, agent definitions or messages. A vault takes effect when you pass its ID in `vault_ids` while creating a session or a deployment.

An environment variable credential is a vault secret that code in the sandbox can use without reading it. The code sees a placeholder, and Managed Agents replaces that placeholder with the real value only in outgoing HTTPS requests to hosts the credential allows. The model therefore has no direct access to the secret, with one exception: a service can send it back, as an endpoint that echoes request headers does. Environment variable credentials are not available with self-hosted sandboxes.

Two settings on the credential control the swap. The first, `networking`, decides which hosts receive the real secret. Set it to `limited` and name the exact hosts the key is for. Responses reach the sandbox unredacted, so wildcards, shared-hosting domains and header-echoing hosts should stay off the list. With `unrestricted`, the real secret goes into requests to any host the environment lets the sandbox reach.

The second setting, `injection_location`, decides which part of a request receives the secret, through its `header` and `body` fields. State both fields explicitly. A create request that leaves the object out enables both locations, and an update changes only the fields it contains. Restricting injection to headers narrows where the secret is written in a request, but sandbox code can still use the key on every host the credential allows.